A hobbyist building a chat bot for his code repository asks Claude to list the Python files. The bot displays a friendly sentence about listing them, but no file names ever appear, because his code reads only the text of the reply.

When Claude calls the bash tool on the Claude API (`bash_20250124`), the response has `stop_reason: "tool_use"`, and its content includes a `tool_use` block, which is a request for the application to run something. A response from `claude-opus-5-6` can contain this block:

```json
{
  "type": "tool_use",
  "id": "toolu_01A09q90qw90lq917835lq9",
  "name": "bash",
  "input": {
    "command": "ls *.py"
  }
}
```

The block carries an `id`, the name `bash` and an `input`. His bot should check the stop reason, run `input.command` in its bash session, and send the output back as a `tool_result` block.